**How do I refresh the token from `ant auth login` for my Ruby app without signing in again?**

Run this command:

```bash
ant auth print-credentials --access-token > /dev/null
```

It renews the stored access token and saves the new one when the token has already expired or will expire within 2 minutes. Keep the `> /dev/null` redirect, since its job is to stop the token from appearing in your terminal or logs.

You need this command because the Anthropic Ruby SDK leaves that token's renewal to you. Watch for a warning as well: if the command says it couldn't renew the token, go through the sign-in once more with `ant auth login`.